Requests arrive at 10:00, 10:04 and 10:08, all with the same prompt prefix, and the two later ones find the entry that the first wrote with a 5-minute lifetime. The 10:04 request reset the timer, the 10:08 request reset it again, and the chain can continue without limit while start times stay under 5 minutes apart. Neither reset carried an extra fee, and a 1-hour entry renews the same way. In Claude prompt caching, the event that performs this reset is the cache read.